`output-300k-2026-03-24` is a beta header for the Message Batches API. With it, Claude Sonnet 5 can produce as many as 300k output tokens, well above the 128K cap that applies on the synchronous Messages API.

```text
output-300k-2026-03-24
```

Eight other models accept the header for the same purpose: Claude Opus 5.5, Claude Opus 5, Claude Opus 4.8, Claude Opus 4.7, Claude Opus 4.6, Claude Sonnet 5.5, Claude Sonnet 4.6 and Claude Haiku 5.5.